Several names fail to resolve when a marina's berth-booking assistant moves to version 1.x of the `anthropic` Python SDK: some in the networking code's type hints, two in an old prompt builder. They need different treatment.

The networking names have direct, identical replacements in `httpx2`, the maintained fork of `httpx` that now serves as the SDK's HTTP layer. `anthropic.Transport` becomes `httpx2.BaseTransport`, and `anthropic._types.AsyncTransport` becomes `httpx2.AsyncBaseTransport`. Both `anthropic.ProxiesTypes` and `anthropic._types.ProxiesDict` give way to `httpx2.Proxy`.

```python
# 0.x
def configure(transport: anthropic.Transport, proxy: anthropic.ProxiesTypes): ...

# 1.x
def configure(transport: httpx2.BaseTransport, proxy: httpx2.Proxy): ...
```

The prompt builder's constants, `anthropic.HUMAN_PROMPT` and `anthropic.AI_PROMPT`, were removed too, but nothing replaces them. Swapping in a new name cannot fix that code; it has to stop depending on the two constants.